**Saving a Claude skill file**

A skill file is the package Claude produces at the end of creating a skill through conversation, containing your process in a properly formatted form. Once Claude has created it, you save it so that the skill can work in future chats. In your skills, you can see the skills you have, and you can add or remove them as needed.